**Scope of the managed OTLP lock in Claude Code**

The managed OTLP lock is Claude Code's startup removal of developer-set OpenTelemetry variables that conflict with an `OTEL_EXPORTER_OTLP_*` variable in an administrator's managed settings, available on v2.1.217 or later. Its effect is limited to delivery: it changes where telemetry is sent. What Claude Code collects is unaffected by the removal. Dropping a developer's `OTEL_EXPORTER_OTLP_LOGS_ENDPOINT`, for example, alters the collector that receives the logs and not the data gathered. Sessions exporting to the Enterprise Admin Console's collector aren't covered by the lock's rules.